Spreading AI agents across an organization without top-down mandates is the result that a Code with Claude session description credits to CyberAgent. In that telling, a culture where engineers make their own choices stayed intact while the company pushed adoption forward. The agents adopted at CyberAgent include Claude Code, which the description mentions by name.